**Filtering usage and cost by Claude Science or Claude Meetings from PHP**

Narrowing usage or cost figures to Claude Science became possible in the Anthropic PHP SDK on 2026-12-18, with version 1.23.0. Claude Meetings had become a choice four days earlier, on 2026-12-14 in version 1.21.0, a release that also brought chat and session tags. Both products are options of the product filter in the usage and cost reports.